**The `mail.delete` slug**

`mail.delete` is a slug for `disabled_features`, the key that admins use to turn off features of the Claude for M365 add-ins. It stops Claude from moving mail to Deleted Items or Junk Email, and it does so in every permission mode. In any add-in that has the slug, it also blocks the Microsoft 365 connector's tools that delete mail. Archiving and filing are unaffected.